**My `~/.aws/config` says `us-west-2`, and our Python script honors it. Why would my TypeScript app calling Claude on Amazon Bedrock go to `us-east-1`?**

The two Anthropic SDKs resolve the region differently. Without `awsRegion`, the TypeScript `AnthropicBedrock` client from `@anthropic-ai/bedrock-sdk` reads the `AWS_REGION` environment variable, and if that's absent it defaults to `us-east-1`. It doesn't consult `~/.aws/config` for the region. The Python client does include that file in its lookup, which explains the difference you see.

Fix it by setting `AWS_REGION` in the app's environment or by passing the region in code:

```typescript
import AnthropicBedrock from "@anthropic-ai/bedrock-sdk";

const client = new AnthropicBedrock({
  awsRegion: "us-west-2"
});
```